**Is there a video on using two Claude models together? I'd rather watch someone explain the architecture first.**

Anthropic's webinar "Building on the Claude Platform" walks through the advisor and orchestrator patterns. Those are the two shapes in which Anthropic measured adding a second model. Find it at www.anthropic.com/webinars/building-on-the-claude-platform-claude-fable-5-and-model-orchestration-patterns.

Multimodel architectures are tradeoffs between cost and intelligence, and they are narrower levers than prompt caching. In Anthropic's October 2026 coding benchmark on Claude Managed Agents, Claude Opus 5.5 at `medium` effort orchestrating Claude Haiku 5.5 subagents at `medium`, with no added prompt, cost 30% less than Claude Opus 5.5 alone at `medium` and passed 3.3 percentage points fewer attempts. Part of the subagent loss came from that evaluation's own rules.